The proxy-to-upstream connection in an MCP tunnel stack is the hop from the tunnel proxy to your MCP server, and it supports IPv4 only. It shouldn't be confused with the cloudflared-to-edge connection, whose egress range appears in the tunnel network requirements. That range describes a different hop, from cloudflared out to the tunnel edge. Both connections belong to MCP tunnels on Claude Platform, which are in research preview.